The description of "DRI-ing Your Career," a claude.com webinar dated October 13, 2026, opens with the claim "Your career is yours." It argues that this was always true, but that when the job market was hot it didn't seem necessary to think about it, and that now it is necessary. The description calls the topic personal and says there are no clear answers. What the session offers instead is structures and prompts to help attendees figure out what makes sense for them. DRI means Directly Responsible Individual, and the views are the speakers' rather than Anthropic's.